**Decision guide: should this Claude tool be strict?**

Strict tool use is a Messages API option, set with `strict: true` on a tool definition, that makes Claude's tool input match the tool's `input_schema`. The restrictions below are current as of October 2026.

**Does your backend reject calls that Claude produced?** If so, turn strict on. Without it, Claude usually honors the schema but nothing enforces it, so a required field may be missing or an integer 2 may arrive as the string "2". A Claude Academy demo recorded in September 2026 on Claude Haiku 4.5 (`claude-haiku-4-5`) measured the difference. Its validator, the code checking each call, rejected 79 of 100 requests with a handwritten schema and strict off. It rejected none once the schema was generated from the validator and strict was on. Newer models may give different results.

**Will the tool be used through programmatic tool calling?** In that feature, Claude writes code that calls your tools. It can't use strict tools, so a tool called this way cannot be strict.

**Were you planning to force the call?** Setting `tool_choice` to `any` or `tool` forces a tool call, and some models refuse it. The request returns a 400 error on Claude Fable 5.1, Claude Mythos 5.1, Claude Opus 5.5 and Claude Sonnet 5.5. With those models, keep the default `auto`.

**Would the schema itself contain protected health information (PHI)?** Strict compiles the schema, and the compiled form lacks the same PHI protections that prompts and responses get. Before enabling strict, confirm that no PHI appears in a property name, an `enum` or `const` value, or a `pattern` expression.